Drafting a protocol requires data from earlier phases, so a user of the clinical-trial-protocol skill (anthropics/healthcare repository) whose waypoint files are absent gets an error asking them to run Step 0, Step 1 and then Step 2 in order. Someone who chooses to skip the foundation sees a different message:

```
Protocol foundation skipped at user request.
Step 2 not completed - no waypoint files created.
User can return to this step later if needed.
```

Both responses belong to the error handling of the Protocol Foundation subskill, Step 2.